**Two read-only mounts for the Agent Proxy pod**

In Kubernetes, Claude Code's self-hosted Agent Proxy needs to see both its secrets file and the credential values. The file arrives from the `agent-proxy-secrets-file` ConfigMap, mounted read-only at `/etc/agent-proxy-config`. The values arrive through a projected volume, mounted read-only at `/etc/agent-proxy-secrets`, with one `sources` item per Secret:

```yaml
volumes:
  - name: secret-values
    projected:
      defaultMode: 0440
      sources:
        - secret:
            name: example-api-token
```

An existing `fsGroup` stays as is; a pod without one should get a group containing only the proxy's user. The pod spec tells the proxy to use `/etc/agent-proxy-config/secrets.yaml` by setting `SELF_HOSTED_AGENT_PROXY_SECRETS_FILE`.